**Q: My evaluation finished in the "Claude with Amazon Bedrock" course. Where do I see why each test case got the score it did?**

Open output.html in your browser. When you run an evaluation with the `PromptEvaluator` class, the Python class that wraps the evaluation pipeline in this Claude Academy course, it generates that file as a report.

The report gives detailed results for each test case. You see the score, the reasoning, and the actual output that your prompt generated. That lets you read a case's output together with its score and reasoning, so you are not limited to one overall number when you decide what to change in the prompt.